Claude Sonnet 5.5 is not an accepted advisor for Claude Sonnet 5.6. With the advisor tool, which is in beta, a Claude API request to Claude Sonnet 5.6 that names Claude Sonnet 5.5 as the advisor comes back with a 400 error. Code configured that way has to pick a supported advisor when it migrates, and Claude Sonnet 5.6 itself is one valid choice.